**Loading an existing Claude Desktop configuration into the admin console**

An existing Claude Desktop configuration can be brought into the Enterprise Admin Console either as a chosen file or as pasted text. Some values, API keys and bootstrap keys among them, can't be stored, and the console lists them alongside the changes for review. The console retains its saved connection whenever the one in the file is not storable. Before clicking **Replace configuration**, the administrator makes sure no secret is in the request headers. The process begins with **Import configuration…** on **Organization settings > Desktop 3P > Connection**.